**Q: I administer Claude Code with more than one managed-settings source. On an older build, `allowManagedDomainsOnly` seemed to have no effect. Did I misconfigure it, or was that a bug?**

It may have been a known security bug. Before the fix, Claude Code ignored both `allowManagedDomainsOnly` and `allowManagedReadPathsOnly` in one situation: a managed-settings source with higher priority had no `sandbox` block. If your higher-priority source lacked that block, your symptom matches.

Claude Code 2.1.126 (May 1, 2026) fixed it and labeled the change a security fix. If you depend on either key and layer several managed-settings sources, run `claude --version` on your machines and update any installation older than 2.1.126.